The StackQL MCP Server is a plugin listed in the Claude marketplace. Its listing describes it as a "SQL-native query and provisioning engine for cloud infrastructure", which covers two jobs: querying cloud infrastructure and provisioning it, with SQL as the native language for both. According to the same listing, the engine is served over MCP, the Model Context Protocol, via this command:

```
stackql mcp
```